Leaving effort unset on the Claude API yields `medium` on three current models, Claude Haiku 5.5, Claude Sonnet 5.6, and Claude Opus 5.6, and `high` on just one, Claude Fable 5.2. All four use adaptive thinking, deciding their own thinking amount under that effort setting. "Adaptive (always on)" describes Claude Sonnet 5.6, Claude Opus 5.6, and Claude Fable 5.2, whereas plain "Adaptive" describes Claude Haiku 5.5.